Traveling abroad, or using a VPN that connects from a country other than the US, hides one item from Claude's sidebar or side menu until you're back; the banks you linked remain linked meanwhile. The same item can be absent because the plan isn't Pro, Max or Ultra, because you are signed in to a Team or Enterprise account instead of a personal one, because the app needs an update, or because the beta hasn't been turned on for your account yet. That item is "Personal Finance," where Claude shows your balances and spending.